A red, yellow or gray mark on lines of your GitHub pull request can be a finding from Claude's managed Code Review service. Red indicates an Important finding, yellow a nit, and gray a bug that predates the pull request. Findings appear this way when they point to a line yet weren't posted as inline comments. They are displayed as annotations in the **Files changed** tab.